For event-driven automation that involves complex logic, the plugin-dev workflow for Claude Code plugins favors prompt-based hooks. It keeps hooks portable by having Claude use `${CLAUDE_PLUGIN_ROOT}`, and it relies on `test-hook.sh` and `validate-hook-schema.sh` for testing. If a hook requires a script, the specified location is `examples/` rather than `scripts/`, while the configuration itself is written to `hooks/hooks.json`. Together these rules form the hooks procedure in Phase 5 (Component Implementation) of `/plugin-dev:create-plugin`.